**Replaying the assistant turn with tool results (Claude API, extended thinking)**

The assistant turn in a Claude API tool-use conversation is the model's response holding its reasoning, any text and its tool requests. With extended thinking enabled, the follow-up request that delivers tool results must include this turn exactly as it arrived: every `thinking`, `redacted_thinking`, `text` and `tool_use` block, unmodified and in the original sequence. In the Python SDK, passing the earlier `response.content` does that. Below, `question` is the original user message and `tool_result_turn` is the user turn holding the `tool_result` blocks.

```python
messages = [
    {"role": "user", "content": question},
    {"role": "assistant", "content": response.content},
    tool_result_turn,
]
```